Ravi starts a refactoring job in Claude Code with several agent teammates running in-process, then leaves his desk and follows the session through Remote Control. One teammate stops to ask permission for a command. His habit has been to walk back to the terminal, approve it, and leave again.

Claude Code 2.1.336, dated December 3, 2026, added answering an in-process agent teammate's permission prompt from Remote Control. When such a teammate asks whether it may take an action, Ravi can give his answer in Remote Control without returning to the keyboard where the session started.

The addition was described for in-process teammates, the kind Ravi is using. Before relying on it for a long job, he can check that his installed version is 2.1.336 or later:

```
claude --version
```